**Do git clones and GitHub API calls from Claude Tag need a domain entry in Agent Proxy?**

In an Anthropic-hosted Claude Tag environment, those requests aren't evaluated by Agent Proxy's allow layers at all. Agent Proxy, the boundary between Claude's sandbox and outside systems, checks other outbound requests against three layers: a credential's allowed websites, allowed domain entries, and the environment's network access setting. GitHub API requests and git operations are the exception and travel through a separate GitHub proxy. So if a clone or a GitHub API call misbehaves in an Anthropic-hosted environment, those three layers aren't what governs it.